**Asking a cited question in a single user turn**

A question and the document that answers it do not need separate messages in the Claude API. A developer who wants a cited reply can put both in the same user turn, ordering the document ahead of the question, and send that turn through the Python SDK's `client.messages.create` method. Below, `client` is an `anthropic.Anthropic` instance, and the model is `claude-sonnet-5-5`, the value given to `MODEL` in the Claude Cookbook citations notebook.

```python
MODEL = "claude-sonnet-5-5"
document = {
    "type": "document",
    "source": {"type": "text", "media_type": "text/plain", "data": "<document text>"},
    "title": "Loyalty Program Details",
    "citations": {"enabled": True},
}
QUESTION = "How does PetWorld's loyalty program work? When do points expire?"

context_response = client.messages.create(
    model=MODEL,
    max_tokens=2048,
    messages=[{"role": "user", "content": [document, {"type": "text", "text": QUESTION}]}],
)
```